The draft spreadsheet that a junior banker received shows a year as 2,024, a dollar sign on the employee count and a margin written as 0.15. He wants one set of rules that prevents all three mistakes. The datapack-builder skill in the investment-banking plugin of Anthropic's financial-services repository gives Claude formatting rules to apply systematically to each tab of the workbook. Headers are bold, left-aligned and in 11pt font. Financial data in millions uses the currency format `$#,##0.0`, while operational data such as headcount uses `#,##0` with no dollar sign. Percentages use `0.0%`. Years are stored as text, which prevents Excel from inserting a comma. Negatives appear in accounting format with parentheses. A single underline goes above subtotals and a double underline goes below totals.